`download_started` and `download_failed` are two download events placed in a `browser_state` block's `state_changes` by applications running the Claude API's browser use tool (`browser_toolset_20260801`). The first has `download_id` and `url`, the final URL serving the file after redirects, and goes on the result of the call during which the download began. The second has `download_id`, `url` and an optional `error` holding the browser's reason if it gives one; send it on failure or cancellation.

```json
{
  "type": "download_started",
  "download_id": "dl-1",
  "url": "https://example.com/pricing/price-list.csv"
}
```